Marcus, a hobbyist, added a loading animation to his Claude Code mod, an add-on that draws inside a session. Where the animation should be, a line tells him almost nothing:

```text
my-mod: Client client/spinner.js: the module failed without a message
```

The line means that the mod's `Client`, here the code in `client/spinner.js`, failed with an error that carries no message. A bare throw like this one produces it:

```js
throw new Error()
```

Marcus finds the throw in his `Client`'s code and gives the error a message:

```js
throw new Error("spinner frames are missing")
```

Claude Code's line then shows that message as the reason. Before Claude Code v2.1.289, the same failure showed `Error` as the reason instead, so a bare `Error` on an older release can point to an empty throw as well.